Answer, specifics, context, next step: that is the order prescribed for a small-business web page. The answer goes in the opening two sentences. Prices, timelines, inclusions, exclusions and the service area follow. After those comes the background on why the work matters, how it gets done and what the customer should expect. A single clear action (call, book, ask) closes the page. The sequence comes from content_rewrite.md, a reference in the seo-ai-visibility skill of Anthropic's small-business plugin.